**Q: I'm designing a database table for the Slack channels we manage through the Claude Tag API. Is one ID column enough?**

Plan for two columns, because each channel has two identifiers in this beta API for Claude Enterprise organizations.

The first is issued by the Claude Tag API and starts with `slch_`. It is the `id` on the channel, and it is the value of `slack_channel_id` in request bodies and responses.

The second belongs to Slack and starts with `C` or `G`. You read it from `slack.channel_id`, and it is what the `slack_channel_id` query parameter expects.

Labeling the columns by issuer helps, since the name `slack_channel_id` alone doesn't say which ID is meant. The prefix tells them apart: `slch_` is the API's, and `C` or `G` is Slack's.